A gardening app lets members post questions about sick houseplants, and Claude now screens those posts. The product manager wants a number before launch: how often does the filter get it right? The developer is about to design a scoring method from scratch.

There is no need to. Deciding whether a post should be moderated means assigning it to a class, so content moderation is a classification problem. The techniques in the Claude Cookbook's classification recipe (https://platform.claude.com/cookbook/capabilities-classification-guide) therefore apply directly to measuring the accuracy of a Claude-based moderation system.

The developer collects example posts that should be flagged and posts that should not, including hard edge cases, and evaluates the moderation prompt with the recipe's methods. After launch, tracking metrics such as precision and recall shows where the prompt needs refinement.